**`claude mcp add` and `claude --debug=mcp` for testing skills**

`claude mcp add` and `claude --debug=mcp` are the two terminal commands that begin a test of an MCP server's skills in Claude Code. The first adds the server, here over HTTP and under the name `docs`. Replace the example URL with the server's own. Run the second command afterward. The debug log names any skill entries that were dropped.

```bash
claude mcp add --transport http docs https://mcp.example.com/mcp
claude --debug=mcp
```